**Q: Zoom Phone scopes for basic device CRUD?**

The granular scopes reference in the Zoom plugin (part of Anthropic's knowledge-work-plugins repository) lists one OAuth scope per operation, all on the `device` resource. Adding a device uses `phone:write:device`, getting device details uses `phone:read:device`, updating a device uses `phone:update:device`, and deleting one uses `phone:delete:device`. Each takes an `:admin` or `:master` suffix. The `:admin` forms look like this:

```
phone:write:device:admin    # Add a device
phone:read:device:admin     # Get device details
phone:update:device:admin   # Update a device
phone:delete:device:admin   # Delete a device
```

Replacing `:admin` with `:master` gives the other listed variant, such as `phone:delete:device:master`.